**I remember reading that Sett, the playable-ad company, works with Claude through AWS. Did I get that right?**

Yes. Anthropic's case study on Sett lists the product as the Claude Platform and names AWS as the partner. It classifies Sett as a small software company located in the EMEA region. The case study also describes the help Sett received during implementation: the teams at Anthropic and Amazon Bedrock supported Sett on operational aspects and helped resolve scaling challenges efficiently. Sett builds playable ads, the interactive mini-games used to acquire users for mobile games.